Every proposed saving for a Claude-powered app should arrive with a claim about how it works, made before the eval runs. The run's measurements are then read for that specific effect. If the claim was "this edit removes duplicate lookups", the tool-call count has to fall, and a reduced bill with no such drop does not count as confirmation. Eval-driven cost-reduction searches enforce this through the mechanism gate, the third of their adoption gates.